Letting a workload act on Claude Platform as a non-human identity, based on a token from an OIDC identity provider, involves three pieces. The provider is registered as a federation issuer (`fdis_...`). The identity being acted as is a service account (`svac_...`), the same kind that service account keys act as. The mapping from the issuer's tokens to service accounts and scopes is a federation rule (`fdrl_...`). The Admin API manages all three, accepting only an `org:admin` access token for them, and together they support Workload Identity Federation.